Proof by intimidation is a label used in the presentation guide of Anthropic's math-olympiad skill for phrases that assert a step instead of showing it. The guide quotes three: "It is trivial to see that…", "Obviously…" and "A standard argument shows…". Its reasoning is that a step which really is trivial needs only one sentence, so the presentation agent, which rewrites proofs after verification, should write that sentence.